`google-sheets-data-validation` is a skill included in Google Sheets Skills - Automations.app, the plugin by Automations.app in the Claude marketplace's Databases category. Its job is designing trackers in Google Sheets. The listing names three features that it uses in those trackers: validation rules, dropdowns and conditional formatting.